**Tutorial: write a commit message Skill for Claude Code**

Claude Code reads custom Agent Skills straight from the filesystem, so this tutorial needs no upload. A Skill is a directory that holds a `SKILL.md` file.

**1. Choose a location.** Put the Skill in `~/.claude/skills/` to keep it personal, or in `.claude/skills/` to make it part of one project. This one is personal.

```bash
mkdir -p ~/.claude/skills/commit-messages
```

**2. Choose a `name`.** The value may use lowercase letters, numbers and hyphens, up to 64 characters. XML tags are forbidden, and so are the reserved words `anthropic` and `claude`. `commit-messages` passes. `Commit_Messages` fails on its capitals and underscore, and `claude-commits` fails on the reserved word.

**3. Write `SKILL.md` in the new directory.**

```markdown
---
name: commit-messages
description: Drafts commit messages from staged changes. Use when the user asks for a commit message.
---

# Commit Messages

## Instructions
1. Read the staged changes.
2. Write a short summary line in the imperative mood.
3. Add a body that explains why the change was made.

## Examples
Staged change: a retry added to the upload function.
Summary line: Retry failed uploads
```

**4. Check the file.** Both required frontmatter fields are present. The `description` gives the Skill's job in its first sentence and the moment to use it in its second. It is non-empty, far below the 1,024-character limit and free of XML tags. The body follows the template's order: a title heading, step-by-step instructions, then concrete examples.

**5. Share it if needed.** Move the directory into a project's `.claude/skills/`, or distribute it through a Claude Code plugin. In either place it stays separate from Skills on claude.ai and the Claude API.